`zoom/meetingsdk-web-sample` is the GitHub repository that holds Zoom's official samples for both integration options of the Meeting SDK for Web, according to the Zoom Meeting SDK Web skill in the partner-built Zoom plugin. Those options are Client View, which is full-page, and Component View, which is embeddable. The same skill describes `zoom/meetingsdk-react-sample` as a React integration built with TypeScript and Vite.